**A failed command is not evidence that pings are blocked**

An error from a test can look like success when you hope that traffic is blocked. In self-hosted Claude Managed Agents on Kubernetes, only a report of `100% packet loss` shows that a sandbox can't send pings. A different error says nothing about the network, so correct it and rerun. A reply from the other pod means that you need to block pings on the nodes. The test, known as the ping check, goes from one sandbox pod's `worker` container to another pod's address:

```bash
kubectl -n cma exec <first-pod-name> -c worker -- ping -c 2 -W 2 <second-pod-address>
```